**How does the Field monitor agent know where Notion is?**

I'm new to Claude Managed Agents. The Field monitor template writes its weekly digest to Notion, and I can't work out which part of the configuration points it there.

**Answer:** Look at the `mcp_servers` list in the frontmatter of `agent.md`, the agent definition file. That list declares the MCP servers, meaning the external tool servers that the agent connects to. Field monitor declares one:

```yaml
mcp_servers:
  - name: notion
    type: url
    url: https://mcp.notion.com/mcp
```

The entry has three keys. `name: notion` labels the server, `type: url` says that it is identified by a URL, and `url` gives the address, `https://mcp.notion.com/mcp`. The template's `tools` list then refers to this server by the name `notion`.